A veterinary clinic's appointment-triage agent runs on the Claude API, and its developer has been asked to make each conversation cheaper. Her plan is to rewrite every sentence of the system prompt more tersely.

A better first pass reads the prompt for instructions that cause redundant actions, such as a rule to look up the schedule again before replying. Measured cost in Claude apps scales with the extra actions a prompt triggers, not with its length. Longer text that triggers nothing was nearly free, provided it was cached.

She should mark each line that makes Claude call a tool again or deliberate again, change those lines first, and trim words afterward. Each eval round should move one lever, so the result can be attributed. The pattern was measured on representative benchmark evals and needs re-measuring on the clinic's own eval.